Most requests to a museum's cataloging agent concern one artifact, but twice a year a curator drops in several hundred donation records. The developer enabled dynamic workflows for those large intakes and considered the job finished, leaving the `system` prompt exactly as it was.

In Claude Managed Agents (beta), the `workflows` setting gives the agent the ability to start a workflow run, which handles many-piece work better than a roster of subagents. It does not say when to start one. That guidance belongs in a line of the agent's `system` prompt, and workflows should not be turned on without it.

The line must also be conditional. A rule such as "always start a workflow run" is the wrong kind, since every agent in a run uses tokens. Something like this fits the museum: "Start a workflow run when a request contains a large batch of records; catalog single artifacts yourself."